**A letter to the colleague taking over our custom tool service**

Dear Tomasz,

You are inheriting the client that runs custom tools for our Claude Managed Agents sessions. The feature is in beta, and our sessions are multiagent, meaning that the primary thread's agent delegates to subagents, each of which works in a session thread of its own.

One connection is enough to see what is wanted from us. Anything that a subagent needs from the client, either a tool permission or a custom tool's result, gets cross-posted to the primary thread (the session-level event stream), and `session_thread_id` tells you where it came from. A custom tool call shows up as `agent.custom_tool_use`. We run the tool and post `user.custom_tool_result` with `custom_tool_use_id`. The server finds the right thread by itself, just as it does for a `user.tool_confirmation`. If you work in another SDK, the field is `customToolUseId` in Java, `customToolUseID` in PHP, and `CustomToolUseID` in C# and Go.

Please don't make the work wait for `session.status_idle`. A session becomes `idle` only once no thread is `running`, so one busy sibling can delay that event until long after the call was made. Act on each call's outcome as soon as its cross-posted `agent.custom_tool_use` event comes in.

Expect to see our replies twice if you also read a subagent's stream. The same response can appear on the primary thread and on the subagent's thread under different `id` values. Pair the copies by `type` plus `custom_tool_use_id`, or by `type` plus `tool_use_id` for a confirmation, and never by `id`.

Best regards,
Ines